Before switching a structural engineering calculator's explanation feature from Claude Opus 5 to Claude Opus 5.5, the developer wants to read what Anthropic has published about each. He has a bookmark for Opus 5 and assumes the newer model was added to the same page.

Claude Opus 5.5 has a document of its own. Anthropic's detailed documentation of a model is called a system card, and these two Opus versions have one each. The Claude Opus 5 System Card is at https://www.anthropic.com/claude-opus-5-system-card, and the Claude Opus 5.5 System Card is at https://www.anthropic.com/claude-opus-5-5-system-card. The addresses differ only in `5` versus `5-5`, so they are easy to confuse at a glance. To compare the current model with the planned one, he opens both. Each is also linked from the Claude Platform "Model cards" page.